**Q: How should I word an API bug so Claude Code knows what "fixed" means?**

State the expected behavior and the actual behavior as clear acceptance criteria. Anthropic's guide on scaling agentic coding gives this example: "Expected: API returns 200 status with user data. Actual: Returns 401 with 'invalid token' message." According to the guide, this format gives Claude Code concrete targets to work toward. It also recommends sharing the specific code files, configuration files or data that relate to the issue, and gives a simple reason: Claude Code can't debug code it can't see.